# How to pick scopes for a Zoom group management app

These steps use the granular OAuth scopes reference in the partner-built Zoom plugin of the anthropics/knowledge-work-plugins repository. A granular scope is the string listed against a Zoom API endpoint. The base scopes below are each written with an `:admin` or `:master` suffix, because the Zoom User Groups endpoints list no unsuffixed form.

**Step 1: Cover the group itself.** Creating a group uses `group:write:group`, fetching one uses `group:read:group`, and listing groups uses `group:read:list_groups`. Updating and deleting use `group:update:group` and `group:delete:group`.

**Step 2: Add membership scopes.** Members are added with `group:write:member`, listed with `group:read:list_members`, updated with `group:update:member` and removed with `group:delete:member`.

**Step 3: Decide whether the app handles group admins.** Listing admins uses `group:read:administrator` and deleting one uses `group:delete:administrator`. Adding admins is the exception among Groups endpoints: "Add group admins" lists `group:write:administrator:admin` alone, with no `:master` counterpart.

**Step 4: Choose the kinds of settings.** General group settings use `group:read:settings` and `group:update:settings`. Locked settings have a separate pair, `group:read:lock_settings` and `group:update:lock_settings`. Webinar registration settings use `group:read:registration_settings` and `group:update:registration_settings`.

**Step 5: Write out the suffixed strings.** An app that creates a group, adds members, appoints an admin and updates the locked settings has this list in the `:admin` variant:

```
group:write:group:admin
group:write:member:admin
group:write:administrator:admin
group:update:lock_settings:admin
```

Three of these four have a `:master` variant in the reference. The third line does not.